`anthropic.MessageBatchProcessingStatusEnded` is the value that tells a Go program to stop polling a Claude Message Batches API batch. With the Anthropic Go SDK, the program calls `client.Messages.Batches.Get` repeatedly, compares `batch.ProcessingStatus` with this constant, and sleeps between calls, for example for 60 seconds. While it waits, `batch.RequestCounts.Processing` gives the number of requests that are still being processed.

```go
for {
    batch, err = client.Messages.Batches.Get(ctx, batch.ID, anthropic.MessageBatchGetParams{})
    if err != nil {
        log.Fatal(err)
    }
    if batch.ProcessingStatus == anthropic.MessageBatchProcessingStatusEnded {
        break
    }
    fmt.Println("processing:", batch.RequestCounts.Processing)
    time.Sleep(60 * time.Second)
}
```